**Q: The reporting prompt in the Claude Code ROI guide is labelled a simplified example. Where's the full version, and can I see what a finished report looks like before I set anything up?**

Both are files in the GitHub repository `anthropics/claude-code-monitoring-guide`. The complete report prompt, with all metrics and detailed instructions, is in `report-generation-prompt.md`. A complete generated report, with all of its visualizations and metrics, is in `sample-report-output.md`. The guide itself, `claude_code_roi_full.md`, links to each of them. Inline, it shows a shorter `claude -p` prompt and excerpts of the sample report, including an executive summary and a list of key insights.